**What did the VS Code extension get in Claude Code 2.1.277? I sign in with an API key, if that matters.**

It matters for one item. Session cost and token usage were added to the Account & usage dialog and the session manager where plan limits do not apply: Vertex, Bedrock, Foundry and API key.

The release also added:

- A Sign out row in the panel menu, with `/logout` in the typed command menu.
- A Copy response button on responses, plus a typed `/copy`.
- Background shells and other running tasks in the agent map, each with a Stop; typing `/tasks` opens the map.
- An "Unarchive all" action on the Archived sessions group.